**If a subagent needs my approval in a multiagent Managed Agents session, does my code have to relay that upward?**

*I was about to build a forwarder that copies those requests into the main thread.*

You can drop the forwarder, because the platform does that work. In a multiagent Claude Managed Agents (beta) session, the server cross-posts a subagent's blocking events to the primary thread. Blocking events are the tool calls that wait on an answer from you, such as a custom tool call or a call that needs confirmation under a permission policy. A client following the primary thread will therefore see the calls that subagents are blocked on, alongside the primary thread's own events.